**Empty `thinking_delta` events as a progress signal**

On Claude Opus 5.6 and Claude Sonnet 5.6, an empty `thinking_delta` event in a Claude Messages API stream should be counted as progress. These two models do not stream thinking summaries while Claude is thinking. If a `thinking` block gets a summary, it is delivered after that block's thinking has ended, and a block might not get one. A client that treats the empty events as activity in the meantime avoids timing out.